Chat and support is the one workload category marked "test first" for Messages API code that ran without thinking and is being considered for Claude Sonnet 5.6. Thinking cannot be disabled on that model and it takes time, so replies can begin later than users are used to. The other categories carry a plain recommendation to move to Claude Sonnet 5.6: classifiers, along with coding, agent and document workloads.